A community radio station's website has a small tool that turns show notes into blurbs. It was built on Claude 2.1 with Claude Sonnet 3 as a backup, and a volunteer reports that both paths now fail on every attempt. The developer suspects an expired key or a network fault.

The model choice explains the failures. On July 21, 2025, Anthropic retired three models: Claude 2.0, Claude 2.1, and Claude Sonnet 3. After the retirement, all requests to these models returned an error. Retrying will not succeed, and the backup fails for the same reason as the primary, since both were retired on the same day. Dropping back to Claude 2.0 is not an option either.

The fix is to point both paths at a model that has not been retired. Anthropic's Model deprecations page covers retirements.